Agreement on a change comes before code in one exercise of Anthropic's Claude Code training. The change is settled in Claude Code's plan mode, and only then does Claude Code build it and run the tests. This exercise is the "plan, then build" step of the free, 90-minute Claude Code Level 1 workshop, in which attendees work on a real ticket.